**Q: New to Claude here, and my company accesses it through Microsoft Foundry. A teammate said refused prompts can be retried on a second model. What's the way to do that on our setup?**

Do the retry from your side. Your teammate probably means server-side fallback, a beta where the API itself retries a refused request on another model when you set the `fallbacks` parameter. Microsoft Foundry doesn't offer it, and sending the parameter there returns a 400 `invalid_request_error` that reads ``The `fallbacks` parameter is not supported for Azure AI Foundry requests.`` (Azure AI Foundry is that message's name for Microsoft Foundry.)

You have two options on Foundry: use client-side fallback, or write your own retry that sends the refused request again. With either one, leave `fallbacks` out of the request.